**Glossary: Java SDK types you meet when defining a Claude Managed Agents agent**

**Agent.** A reusable, versioned object that holds a model, a system prompt and tools. `client.beta().agents().create(...)` returns it, and `agent.id()` and `agent.version()` identify it afterwards.

**`AgentCreateParams`.** The request for a new agent, from `com.anthropic.models.beta.agents`. Its builder takes `.name(...)`, `.model(...)`, `.system(...)` and `.addTool(...)`:

```java
var agent = client.beta().agents().create(AgentCreateParams.builder()
    .name("Test Writer")
    .model(BetaManagedAgentsModel.of("claude-opus-5-6"))
    .system("You write unit tests.")
    .addTool(toolset) // a built BetaManagedAgentsAgentToolset20260401Params
    .build());
```

**`BetaManagedAgentsModel`.** The type that names the agent's model, also in `com.anthropic.models.beta.agents`. `BetaManagedAgentsModel.of("claude-opus-5-6")` goes into `.model(...)`.

**`BetaManagedAgentsAgentToolset20260401Params`.** The agent toolset, imported from the agents package. Its builder accepts a default config through `.defaultConfig(...)`.

**`BetaManagedAgentsAgentToolsetDefaultConfigParams`.** That default config, again from the agents package. Its builder has `.permissionPolicy(...)`.

**`BetaManagedAgentsAutoPolicy`.** The `auto` permission policy, available from Java SDK 2.63.0. A built instance goes into `.permissionPolicy(...)` on the default config builder, and the default config then goes into the toolset's `.defaultConfig(...)`. Under this policy a call can pause for approval; unattended runs answer `deny`, and no run should answer `allow` to every paused call.

**`BetaManagedAgentsAgentParams`.** A session's reference to an existing agent, written as `BetaManagedAgentsAgentParams.builder().id(agent.id()).version(agent.version()).build()`. The name suggests the agents package, but the import is `com.anthropic.models.beta.sessions`.

**`SessionCreateParams`.** The request for a new session, in the same `com.anthropic.models.beta.sessions` package. Its `.agent(...)` method receives the reference above.